A developer who would rather not set up a first Claude Managed Agents agent by hand can hand the job to Claude Code. Managed Agents, which is in beta, runs autonomous agents in sessions, and Claude Code can take care of the agent setup. The way to request this in Claude Code is the `/claude-api` command with the argument `managed-agents-onboard`:

```text
/claude-api managed-agents-onboard
```